Phase 3 of Anthropic's forward deployed engineering (FDE) agent playbook is titled Build, evaluate, and prove it in production. Teams typically run it in five steps: build a prototype, create the evals that define what good looks like, hillclimb (improve) the agent against those evals, set up production, and run the agent in production shadow mode alongside the team doing the work today. In practice the steps overlap, yet the FDE team finds it useful to start them in that order.